An agent that hands email work to specialized helpers needs a way to decide which helper fits a given task. In Anthropic's email-agent demo, where every subagent handles its own types of operations and runs its own workflow, that decision is guided by a document called the "Email Agent Subagent Selection Guide". The guide lives at `email-agent/agent/CLAUDE.MD` in the anthropics/claude-agent-sdk-demos repository on GitHub. Anthropic warns that the demo should not be deployed to production or used at scale.